`element-templates.md` is a reference file of the claim-chart skill in the Litigation Counsel plugin (`litigation-legal`) of Anthropic's claude-for-legal GitHub repository. It holds baseline element lists for common civil causes of action and affirmative defenses, and it warns: "These are a baseline, not the controlling law." The elements that control are those of the user's jurisdiction, as stated in the governing statute or in the pattern jury instruction, meaning CACI in California, NYPJI in New York, the federal circuit's pattern charge, or a state-specific pattern. The file says to always confirm those elements before mapping.